Amazon Bedrock gives developers two ways to run computer use with Claude Haiku 5.5, and the older `computer_20250124` tool is to be replaced either way. One option is `computer_20251124`, which works on Amazon Bedrock. The other is the standard replacement in a Claude Haiku 5.5 migration of Messages API code, the toolset with this name:

```text
computer_toolset_20260801
```